Who owned the installed copy decided whether a Mac could move from a browser tab to a dedicated window. If device management had installed the app as root, it never changed modes. If the member's own account owned the app and was able to replace it, installing an update from within the app could make the change, and all other accounts using the same copy then saw the window too. This was the own-window switch in the Claude Science desktop app, which has closed now that Claude Science is in Claude.